"Confirm App Type and Context" is the first check in the Zoom Apps SDK 5-Minute Preflight Runbook, part of the partner-built Zoom plugin in anthropics/knowledge-work-plugins. It has two parts. The app type must be Zoom App in the Zoom Marketplace. The app must also be in the expected running context, meaning the place in the Zoom client where it runs, such as `inMeeting`, `inMainClient` or `inWebinar`. The runbook warns that a context mismatch often looks like missing APIs.